**Worked example: agent identity on Kubernetes for one MCP gateway**

A team runs self-hosted Claude Managed Agents on Kubernetes. It obtained access by contacting its Anthropic account team, and its members sign in to the Claude Console and switch to the organization that has that access. The team wants its gateway at `https://mcp-gateway.example.com` to give each agent separate access, using agent identity: short-lived tokens, signed by the server, that name the calling agent. The signing key already exists at `agent-identity/signing-key.pem`, and its public keys are published at `https://agents.example.com`.

First, the operator stores the key as a Kubernetes Secret:

```bash
kubectl -n cma-server create secret generic cma-agent-identity --from-file=agent-identity/signing-key.pem
```

In the server chart's values file, she sets `server.agentIdentity.secretName` to `cma-agent-identity`.

The settings file comes next. She lists the hostname `mcp-gateway.example.com` in `mcp.allowed_hostnames` and adds this section:

```yaml
agent_identity:
  issuer: https://agents.example.com
  key_file: /run/cma-server/agent-identity/signing-key.pem
  direct:
    audiences:
      - audience: https://mcp-gateway.example.com
        urls:
          - https://mcp-gateway.example.com
```

Here `audience` identifies the one receiver, written as an `https://` URL. The `urls` list holds URL prefixes of the MCP servers that can be sent a token for that audience, so `https://mcp-gateway.example.com/tickets` qualifies.

Because this deployment is on Kubernetes, she follows the regular procedure for applying a change to the settings file. The `docker compose up -d` command is the equivalent step for this setup in the Compose stack.

One task remains before any agent sends a token. The gateway's owner configures the gateway to accept the agents' tokens first, since an agent's calls can fail if it starts sending tokens earlier.